**`claude plugin validate` and misspelled event names**

`claude plugin validate` catches some typos in a Claude Code mod's event names, but not every one. Writing `tool.calls` for `tool.call` fails validation with this message:

```text
"tool.calls" is not an event
```

Writing `tol.call` passes validation, and the mod then doesn't load. Compare each event name with the type definitions Claude Code generates for your build in the mod's `.claude-plugin/types/` directory. Mods are plugins with event hooks and call for Claude Code v2.1.287 or later.